**Q: I was browsing the Anthropic C# SDK and noticed it puts some public types into Microsoft's namespace. Is there a naming rule for those? I'd like to add one without tripping anything.**

There is. Public types that the SDK places in a namespace it doesn't own carry an `Anthropic` prefix. In practice that namespace is `Microsoft.Extensions.AI`, abbreviated MEAI. The prefix keeps the SDK's types from colliding with types that the namespace owner adds later.

A test in the repository, `NamingConventionTest`, enforces the rule, so a new public type in that namespace needs the prefix. You may spot one type without it: `AIContentCacheExtensions` is exempt because it predates the convention.